Agent Platform's request-response logging service is the way to log prompts and completions for Claude Models on Google Cloud (Google managed). Turning it on grants neither Google nor Anthropic any access to your content. Anthropic recommends retaining at least the last 30 days of logs, which help you understand your activity and investigate possible misuse.